**`fallback_message` means ran, not necessarily answered**

`fallback_message` shows up as an entry type in `usage.iterations` when server-side fallback (Claude Messages API, beta) ran a fallback model after a refusal. The entry alone proves only that the model ran. Whether it answered is read from `stop_reason`: any value other than `refusal` means that it did. This excerpt shows a fallback model that answered, with `FALLBACK_MODEL_ID` standing for its ID and other fields omitted:

```json
"stop_reason": "end_turn",
"usage": {
  "iterations": [
    { "type": "message", "model": "claude-opus-5-5" },
    { "type": "fallback_message", "model": "FALLBACK_MODEL_ID" }
  ]
}
```